Two agents are being planned at a furniture wholesaler. One adjusts delivery orders in a desktop program a few times a day. The other checks stock screens all day long, and its bill worries the finance lead. The developer asks whether both should receive screenshots of the same size.

Both agents use computer use on Claude Sonnet 5, the capability for operating a user interface, and image resolution is a choice with cost consequences. In Anthropic's internal testing, sending images at 1080p provided a good balance between performance and cost, which makes it a sensible start for the order agent. The stock checker is particularly cost-sensitive, so 720p or 1366×768 fit it: both cost less and still perform strongly. These are starting points, and the developer should test each agent on real screens to find the ideal setting.